A data engineer has been saying yes to cleanup proposals while combining the plant's records, and he wants to find the list of what he has agreed to so far. In the Claude for Manufacturing plugin, those approvals collect under the heading `### Approved normalizations` in the plant profile. It sits directly below ERP scope, the part of the profile that records how the plant's ERP is set up. The `data-consolidate` skill appends to `### Approved normalizations` on each yes, so an entry is added when an approval is given. The format is defined in `erp-scope.md`. Like the profile's other headings, this one is found by heading match and cannot be renamed for a particular plant.